**Q: My Agent Skill passes all of its automated checks. Can I skip having a person look at the outputs?**

You shouldn't. Assertion grading (scoring outputs against verifiable pass/fail statements) and pattern analysis of the results catch a lot, but they only cover what you thought to write assertions for. A human reviewer brings a fresh perspective and can catch three kinds of problems that the grades miss: issues you didn't anticipate, output that is technically correct but misses the point, and flaws that are hard to express as pass/fail checks. For every test case in your Agent Skill eval, have someone review the actual outputs alongside the grades.